# Choosing a Content Type for an MCP Prompt Message

A Model Context Protocol (MCP) server answers `prompts/get` with messages. Under specification version 2026-07-28, each `PromptMessage` pairs a `role` naming the speaker ("user" or "assistant") with a `content` value. Five content types exist, and the material you want to deliver decides which one fits.

**Plain instructions or questions: `text`.** Natural language interactions use this type more than any other.

```json
{"type": "text", "text": "The text content of the message"}
```

**Something the model needs to see: `image`.** Pick it for multi-modal interactions in which visual context is important. The data MUST be base64-encoded and come with a valid MIME type.

```json
{"type": "image", "data": "base64-encoded-image-data", "mimeType": "image/png"}
```

**Something the model needs to hear: `audio`.** It serves multi-modal interactions that depend on audio context, and the same rule holds: base64 encoding and a valid MIME type are mandatory.

```json
{"type": "audio", "data": "base64-encoded-audio-data", "mimeType": "audio/wav"}
```

**A pointer to extra context: `resource_link`.** A message MAY reference a resource without carrying its contents. The client gets a URI that it can fetch.

```json
{"type": "resource_link", "uri": "file:///project/src/main.rs", "name": "main.rs", "description": "Primary application entry point", "mimeType": "text/x-rust"}
```

**Server-managed material placed in the conversation itself: `resource`.** An embedded resource suits documentation, code samples and other reference material that should arrive with the prompt.

```json
{"type": "resource", "resource": {"uri": "resource://example", "mimeType": "text/plain", "text": "Resource content"}}
```

The last two differ in where the content travels. With `resource_link` the message holds only an address, while with `resource` it holds the content.